A public librarian named Amadou wants to run an evening study group on working with AI. His budget is zero, and he cannot ask attendees to pay a monthly fee just to follow the exercises.

Claude Academy's course "AI Fluency: Framework & Foundations" fits those limits, because no paid subscription is required to complete the course activities. Each participant does need access to a language model, as the course has learners practice by working with one directly. Those who want to use Claude, Anthropic's AI assistant and the one featured in the examples, can visit claude.ai and create a free account. Attendees who already use a different AI chatbot may keep using it, since the principles and skills apply across AI systems.